# Preflight Checks in the Zoom Plugin: The Probe SDK Readiness Gate

The Zoom plugin is a partner-built Claude plugin in Anthropic's knowledge-work-plugins repository on GitHub. Its purpose is to help plan, build and debug Zoom integrations. Among its use cases is one titled "Probe SDK Preflight Readiness Gate", kept at `partner-built/zoom-plugin/skills/general/use-cases/probe-sdk-preflight-readiness-gate.md`.

A preflight check is a test that runs before the main activity begins. Here the main activity is a user joining or starting a meeting or session, and the recommended testing tool is Zoom's Probe SDK. The use case advises running it ahead of join/start flows so that problems with the device, the browser or the network are detected early.

## Situations it suits

The use case gives three situations in which the pattern fits. The first concerns the user's experience: a team wants fewer failed joins and fewer low-quality first-minute experiences. The second concerns decision-making: a team needs a clear pass/warn/fail result before it launches Meeting SDK or Video SDK UX. The third concerns support: a team needs diagnostics in structured form for its support workflows.

## Skills involved

The use case also lists a skill chain, meaning the plugin skills that the work draws on:

1. `probe-sdk`
2. `zoom-meeting-sdk/web` or `zoom-video-sdk/web`
3. `zoom-general`

The middle entry is a choice between two skills, one for the web Meeting SDK and one for the web Video SDK, while `probe-sdk` and `zoom-general` are part of the chain in either case.